To prepare a personalised message for a specific contact or company, a user of the Leadfeeder plugin for Claude can get structured talking points. They are built from visit context and recent signals pulled for the contact or company that the user names. The skill behind them is `outreach-companion`, which the plugin's Claude marketplace listing calls Outreach Companion.